A developer of a novel-writing companion on the Claude API keeps a store of character notes that the assistant should consult, and she plans to raise her eval score by reorganizing those notes. Nothing yet shows that the score responds to them at all.

She should confirm that the mechanism is wired. The check applies to whatever the score is supposed to depend on, whether a tool, a memory store or an instruction file:

1. Disable it and confirm that the score drops.
2. Enable it and confirm in the transcripts that it engages.

For her app, that means one run without the memory store and one with it, then reading transcripts to see the notes being used. If the score barely moves either way, the eval isn't measuring the lever she plans to pull.